The `bar-prep-questions` skill, invoked as `/law-student:bar-prep-questions`, belongs to the Law Student plugin in Anthropic's claude-for-legal GitHub repository. It treats the bar exam as a family of exams rather than one exam, on the grounds that rules that are "correct" on one are "wrong" on another. The skill separates two issues. Exam structure is what the student's jurisdiction administers. Rule content concerns the places where the majority rule, the Uniform Bar Exam (UBE) default and the jurisdiction's own rule can diverge.